**Why can't I call `batches->results()` in PHP?**

*I was sure `$client->messages->batches->results($batch->id)` would return my Claude batch output, but it doesn't work. Am I passing the wrong argument?*

The argument is fine; the method name is the problem. There is no `results()` on `$client->messages->batches` in the Claude API PHP SDK. The single method for fetching Message Batch results is `resultsStream()`, so there is no alternative to look for. Swap the name and iterate over what it returns:

```php
foreach ($client->messages->batches->resultsStream($batch->id) as $entry) {
    // handle $entry
}
```

The beta namespace, `$client->beta->messages->batches`, uses the same names, so switching to it won't get you a `results()` method either.